Before telling the warehouse team that Claude can now read inventory data, Dmitri, a platform engineer, wants proof that the whole chain works from Slack to the API.

He connected the company's OAuth 2.0 server to Claude Tag as an authorization server, and the console's automatic connection check doesn't run for token endpoints, so he verifies it himself. In a Slack channel where the connection applies, he starts a new thread and asks for a small read:

```text
@Claude call GET /openapi.json on https://api.example.com and tell me what the API offers.
```

Then he checks two logs. The authorization server's log should show a JWT bearer grant whose token has the organization's **Subject prefix**, the value that the `sub` of his organization's tokens starts with. The API's log should show a request carrying the access token that the server issued.